A vice president at a buyout firm has finished weeks of work on a target company. She has due diligence findings, a financial analysis and the negotiated deal terms, all in separate places, and the partners who approve investments need one coherent document.

The `ic-memo` skill in the Valuation Reviewer plugin, available in the Claude marketplace, is built for this step. It drafts a structured investment committee (IC) memo for private equity (PE) deal approval. The skill synthesizes three kinds of material, namely due diligence findings, financial analysis and deal terms, into what the plugin's listing calls "a professional IC-ready document." Her three sets of material line up with those three inputs, so she brings them together and uses `ic-memo` to draft the memo that goes before the committee.